**`handler` as the place for filtering**

The `handler` function is where the listener examples of the email-agent demo (`anthropics/claude-agent-sdk-demos`) decide whether an email matters. A listener is a TypeScript file exporting `config` and `handler`, and in these examples `config` names the event but holds no filter. The handler inspects fields such as `email.from` or a lowercased `email.subject` and returns early when the email does not match.

```typescript
export async function handler(email: Email, context: ListenerContext): Promise<void> {
  // Filter in handler
  const subject = email.subject.toLowerCase();
  if (!subject.includes("urgent") && !subject.includes("asap")) return;

  await context.notify(`Urgent email: ${email.subject}`, { priority: "high" });
}
```